The tool output of a web search in Claude for M365 (the Claude add-ins for Excel, PowerPoint, Word, and Outlook) is small when it reaches a custom OpenTelemetry collector: the number of results plus the API's error code, or `ok`. A web fetch's tool output carries that same code, the host of the address, and the length of the page's data in characters. For a PDF, the length counts its base64 text. Search results and page text appear in neither. Custom collectors are available to Claude Enterprise organizations and to direct-provider deployments on Amazon Bedrock, Google Cloud Vertex AI, Microsoft Foundry, or an LLM gateway.